A technical writer maintains an internal wiki that links to two general guides for Anthropic's examples of running agents on a team's own hardware. Both links are dead, and she needs to know what to point readers to instead.

The guides were `docs/usage-guide.md` and `docs/upgrade-guide.md`, part of the self-hosted sandboxes examples for Claude Managed Agents, Anthropic's hosted runtime for stateful, tool-using agents. Both files were removed when the examples moved from anthropics/claude-cookbooks to `managed-agents/self-hosted-sandboxes` in anthropics/claude-quickstarts.

Each provider's README is now its own runbook. It covers four steps: set up, deploy, register the webhook, and test. So her wiki should link to the README in the directory for the provider a team uses, such as `modal/`, `daytona/`, `vercel/` or `cloudflare-worker/`, rather than to a shared guide.